**Q: I've been on Claude Opus for a while. How would I know if it's time to move down to Sonnet or up to Fable?**

Look at how Opus copes with your usual work. If it easily handles everything you give it, Sonnet may also be a great fit. The signal for moving up is the opposite: your hardest projects still fall short even after you raise the effort level, the setting that signals how hard the model should work. In that case, run the same task on Fable and compare the two results. How you get Fable depends on your plan, and on some plans it runs on usage credits.